An inventory script for a bicycle shop calls the Claude API from the developer's Windows PC. She signed in successfully in her Linux terminal on that machine, then launched the script from the Windows side, and it behaved as though she had never logged in.

Anthropic's `ant` CLI can be installed on Windows inside Windows Subsystem for Linux (WSL), using the same curl command as on macOS and Linux:

```bash
curl -fsSL https://platform.claude.com/install/ant.sh | sh
```

One condition comes with this setup. A developer who signs in with the CLI inside WSL (`ant auth login`) must also run the code inside WSL, so that the code finds the sign-in. Her fix is to start the inventory script from WSL, where she signed in. There the Anthropic SDK uses her credentials automatically unless `ANTHROPIC_API_KEY` is set.